**Q: I want to build an agent. Do I have to use Claude Managed Agents, or is the Messages API only for simple one-off calls?**

The Messages API handles much more than one-off calls. It is the primary surface for single requests, streaming chat, tool use, batch processing, prompt caching, structured outputs and custom agent loops, so you can build an agent on it by writing the loop yourself.

Claude Managed Agents, currently in beta, is the Anthropic-hosted option for server-managed stateful agents. It gives you tool execution hosted by Anthropic, persistent agent configs and a sandbox for each session.

Pick the Messages API when you want to write your own agent loop. Look at Managed Agents when you want Anthropic to host a stateful agent and execute its tools.